City staff built an agent that routes residents' pothole and streetlight reports to the right crew. Every request pays full input price for the same instructions and history, and the developer is about to switch to a weaker model to fit the budget.

Two levers on the Claude Platform cut spend without touching quality and should come first. Prompt caching lets repeated context be read from a cache. Input trimming removes unneeded tokens, which in Anthropic's test meant image resizing and tool search.

Anthropic's 20-issue triage job on Claude Sonnet 5 shows their combined size. With caching off, a run cost $3.36 USD. With caching and trimming on, measured August 19, 2026, it cost $0.42 USD, a saving of 88% (87.5% from unrounded means). That test priced cache reads at $0.20 USD per million tokens, a Claude Sonnet 5 rate; cache read prices differ by model.